A warehouse robotics company is adding a private host, `mcp.example.com`, to its self-hosted Claude Managed Agents server so that a fleet agent can call an internal MCP server with its own token. The operator typed the bare host name into the allow list to save time.

Setup for workload authorization grants (beta) includes checking every host entry, and this one has two problems. An `mcp.allowed_hostnames` entry with no port allows every port, so each port in use should be named. Also, a new private host whose DNS records the company controls is listed under `mcp.private_hostnames` too, and there the port is left out.

The corrected allow list reads:

```yaml
mcp:
  allowed_hostnames:
    - mcp.example.com:443
```

The operator then lists `mcp.example.com`, with no `:443`, under `mcp.private_hostnames`. Older entries get the same port check before the servers are restarted.